# Page 1 Compared with Pages 8-10: Two Views of Estimates and Price Target

The earnings update report defined by the earnings-analysis skill in Anthropic's earnings-reviewer plugin (financial-services repository) presents revised numbers twice: briefly on page 1, and in full in the Valuation & Estimates pages.

| Topic | Page 1 | Pages 8-10 |
|---|---|---|
| Rating | Stated clearly, for example MAINTAIN OUTPERFORM or RAISE TO BUY | Not part of the valuation templates |
| Price target | The updated target, prominently displayed | New and prior target, built from percentage weights on DCF, NTM P/E vs. peers and EV/EBITDA, with implied upside from the current price |
| Estimates | A summary table of old and new figures | A detailed table for at least the current and next year |
| Prose | 3-4 paragraph-length ■ bullets | A passage setting the company's NTM P/E against the peer median and arguing for a premium, discount or inline valuation |

DCF means discounted cash flow, NTM means next twelve months, and EV/EBITDA is enterprise value divided by earnings before interest, taxes, depreciation and amortization.

The detailed table on pages 8-10 goes deeper than the page 1 summary. It splits revenue by segment and lists gross profit, EBITDA and operating income, each with its margin, along with net income, EPS on both an adjusted and a GAAP basis, and the P/E and EV/EBITDA multiples. Old, new and change values appear for the current year, while the following year shows only the new estimate.

Both views share the same period notation. An E marks an estimate, as in Q4'24E or the FY2024E column heading, and an A marks an actual result, as in Q3'24A.